How does a ham-radio logbook program tell a finished answer from a request to do something in the shell? Its author had been checking whether Claude's text looked like a command. The bash tool on the Claude API (`bash_20250124`) gives an explicit signal.

When there is shell work to do, the response has `stop_reason: "tool_use"` and its content includes a `tool_use` block whose `name` is `bash`. Asked to list the Python files in the current directory, `claude-opus-5-6` might return this block:

```json
{
  "type": "tool_use",
  "id": "toolu_01A09q90qw90lq917835lq9",
  "name": "bash",
  "input": {
    "command": "ls *.py"
  }
}
```

A `text` block can appear before it in the same response, so the program looks through the content for the `tool_use` block. It reads `input.command`, runs that string in its own bash session, and returns the output to Claude as a `tool_result`.